# The Subagent Instructions in skill-creator

Anthropic's claude-plugins-official GitHub repository includes a plugin called skill-creator. Its skill of the same name guides Claude through creating new skills, improving existing ones and measuring how well they perform. Part of that work is handed to specialized subagents, which are helper agents that Claude spawns for a particular job. Their instructions live in the skill's `agents/` directory, and the skill's `SKILL.md` tells Claude to read a file from that directory when it needs to spawn the subagent the file describes.

The directory holds three files, and each answers a different question about a skill's results.

The first, `agents/grader.md`, covers how to evaluate assertions against outputs. An assertion is a statement to be checked, and an output is what a test run produced, so the grader's subject is whether the two match.

The second, `agents/comparator.md`, covers how to do a blind A/B comparison between two outputs. Where the grader sets outputs against assertions, the comparator sets one output against another. Blind comparison requires subagents, so the skill tells Claude to skip it on Claude.ai, which does not have them.

The third, `agents/analyzer.md`, covers how to analyze why one version beat another. Its subject is the explanation for a result, which is a separate matter from the result itself.

Grading, comparing and explaining are therefore documented separately in skill-creator, with one instruction file for each of the three roles.